A hobbyist building a Zoom helper for his chess club tries to grab the audio and chat controls right after asking to join, and gets nothing usable back. In the Zoom Windows Meeting SDK, controllers are the objects that manage parts of a meeting, fetched from the meeting service with `GetMeetingAudioController()`, `GetMeetingVideoController()` and `GetMeetingChatController()`. The authentication guide in the Zoom plugin for Claude (anthropics/knowledge-work-plugins) says to obtain them only after `MEETING_STATUS_INMEETING`; before that status they come back as `nullptr`. Its example therefore puts those calls in a function named `SetupControllers()` and invokes it from that status case inside `onMeetingStatusChanged`.

```cpp
case MEETING_STATUS_INMEETING:
    g_inMeeting = true;
    SetupControllers();  // NOW safe to get controllers
    break;
```

The guide also warns that the controller pointers are invalid after `MEETING_STATUS_ENDED`.